**Can I look at my Sigma data without leaving Claude?**

Yes. The Sigma connector, listed in the Claude marketplace, lets you explore, search, and query your data in Sigma directly from the Claude interface. A connector here is the link you add to Claude so that it can work with the data you keep in Sigma. The marketplace entry sums up its purpose in one line: "Query, search, and explore your data with Sigma". Those three activities all happen in the conversation with Claude, and two of them share their names with tools that the connector exposes, `search` and `query`. The marketplace page offers the connector through an "Add to Claude" button.